**The Review new key button in Claude Desktop**

**Review new key** is a button that Claude Desktop can show after refusing the SSH host key that a machine presented. Select it, then compare the fingerprint that Desktop displays with the machine's own fingerprint. A match is the only case in which to select **Trust new key**, an action that replaces every key saved for that host. In any other case, select **Cancel** and don't connect. If the machine is managed by someone else, tell that person which fingerprint Desktop displayed.